"Her head turns toward the camera with a soft smile" is acceptable in a Seedance 2.0 reference-to-video prompt, while "The camera slowly orbits around her" is unreliable. The first is an action line: subtle character motion, tied to a specific beat, saying what the subject does, which Seedance respects well. The second is a camera-motion line about how the lens moves, which Seedance ignores or randomizes. This distinction is drawn by the QuickDesign skill in `first-frame-not-camera-motion.md`, in the anthropics/claude-plugins-community repository.